Priya leads a backend team with a long list of open pull requests on GitHub. One morning she sees commits on a teammate's branch from an account she doesn't recognize as a person, and she wants to know who is working there and where that work runs.

The activity comes from PR Steward, an agent that works on a team's open GitHub pull requests. On GitHub, it acts as the Claude GitHub App (https://github.com/apps/claude). Each pull request it takes up is handled in a cloud session.

Her counterpart at a subsidiary runs GitHub Enterprise Server, where the identity is different. There, PR Steward acts as the app that the organization itself created. When either of them wants to know what the agent can do on GitHub, the app to look at is the Claude GitHub App in Priya's case and the organization's own app on GitHub Enterprise Server.